**One iOS project, two ways to authenticate to the Claude API**

An iOS developer may test a Claude-powered app in the Simulator and later run it on real devices that call `api.anthropic.com` directly. Simulator builds cannot attest, so they authenticate with an API key. Installations on physical hardware with a Secure Enclave can instead prove that they are unmodified builds and obtain tokens through App Attest, using the Claude for Foundation Models Swift package (beta, OS 27 betas required, APIs subject to change). Those two methods sit alongside two others on Claude Platform, whose authentication choices include API keys, App Attest, Workload Identity Federation, and CLI sign-in.